Mei runs an HTTP MCP server that reads stock levels for a chain of bicycle shops. Her first version only checks that a request has something in the `Authorization` header. A colleague discovers that yesterday's token still works, and so does a token meant for the company's payroll service.

MCP authorization makes her server an OAuth resource server, the party that validates access tokens and doesn't issue them. Before it processes any request, the server validates the token and also checks that the token was issued for this particular server. An invalid or expired token gets a `401` response.

Mei therefore moves both checks ahead of her tool code. Yesterday's expired token now receives a `401`, and the payroll token is rejected because it wasn't issued for the stock server. Neither request reaches the stock lookup.